# Doughnut charts in the build-dashboard skill: creation and refresh

The `build-dashboard` skill, part of the data plugin in Anthropic's GitHub repository `anthropics/knowledge-work-plugins`, produces a single self-contained HTML dashboard and draws its charts with Chart.js. For a breakdown by category it supplies the helper `createDoughnutChart(canvasId, labels, data)`.

The helper creates a chart with `type: 'doughnut'` and `cutout: '60%'`, and it sets `responsive: true` and `maintainAspectRatio: false`. Each segment takes its fill from `COLORS.map(c => c + 'CC')`, which appends `CC` to every entry in the `COLORS` array, and is outlined with `borderColor: '#ffffff'` and `borderWidth: 2`. The legend is placed at `position: 'right'`, with `usePointStyle: true` and `padding: 15` on its labels.

A tooltip callback reports each segment's share of the whole. It totals the dataset, divides the segment's value by that total, and returns the label, the value passed through the skill's formatter `formatValue`, and a percentage to one decimal place in parentheses:

```javascript
label: function(context) {
    const total = context.dataset.data.reduce((a, b) => a + b, 0);
    const pct = ((context.parsed / total) * 100).toFixed(1);
    return `${context.label}: ${formatValue(context.parsed, 'number')} (${pct}%)`;
}
```

When filters change, the existing chart object is updated by `updateChart`. The function assigns the new labels first. If the first element of `newData` is an array, `newData` is treated as several datasets and each goes to its own index; otherwise all of it goes to the first dataset. The doughnut helper defines one dataset, so a flat list of values takes the second branch. The redraw uses the `'none'` mode, which disables animation for an instant update.

```javascript
function updateChart(chart, newLabels, newData) {
    chart.data.labels = newLabels;

    if (Array.isArray(newData[0])) {
        // Multiple datasets
        newData.forEach((data, i) => {
            chart.data.datasets[i].data = data;
        });
    } else {
        chart.data.datasets[0].data = newData;
    }

    chart.update('none'); // 'none' disables animation for instant update
}
```